**Who provisions the container that the newer web tools run code in?**

Hi, beginner here. I read that recent versions of Claude's web search and web fetch run code internally to filter results. Do I have to create that environment?

The Claude API handles it. In the `_20260209` and later versions, dynamic filtering uses code execution, and whenever the filtering runs, the API sets up code execution for that request automatically. If you enable both web search and web fetch, they use one shared execution container. Your `tools` list doesn't need a `code_execution` entry at all.

You can still include one. In that case choose `code_execution_20260120` or a later version, because the API rejects older code execution versions when they appear alongside these web tool versions.